**How a self-hosted Managed Agents worker authenticates for one session**

A worker that runs a Claude Managed Agents (beta) session in your own sandbox has to authenticate to the API, and it needs a credential to mount memory stores. Both needs are met by a value that Anthropic issues for that session and can attach to the work item, the queue entry claimed for the session. If the claimed item has this value, the worker uses it for authentication. Its field name is `secret`, capitalized as `Secret` in C# and Go.